Hana runs finance operations for a Tokyo design firm. The daily Claude token totals in her spreadsheet don't line up with her local working days, and she asks where each "day" begins and ends.

Her figures come from the legacy Get Messages Usage Report endpoint. Each entry in the response's `data` array is a time bucket with `starting_at`, `ending_at` and a `results` array of usage items. Buckets are snapped to UTC boundaries, so a one-day bucket runs from one UTC midnight to the next, as in this one with its results omitted:

```json
{
  "ending_at": "2025-08-02T00:00:00Z",
  "results": [],
  "starting_at": "2025-08-01T00:00:00Z"
}
```

`starting_at` is inclusive and `ending_at` is exclusive. Intervals with no usage still appear, with an empty `results` list. Hana relabels her date column as UTC. New integrations should use `GET /v1/organizations/analytics/usage` instead.